**Q: Nobody on our team uses our MCP tunnel in Claude Enterprise anymore. Can I just leave it alone and let it fade out?**

Leaving it idle doesn't shut anything down. An MCP tunnel in Claude Enterprise depends on a tunnel stack, the software you deployed on a cluster or host, and that stack continues to run until you remove the tunnel. The tunnel's tokens and its certificate authority (CA) also remain stored on that cluster or host for as long as the tunnel hasn't been removed.

To get rid of the running stack and the stored credentials, go through the removal procedure explicitly. Be sure of the decision before you start, because removing a tunnel is permanent.